To pick out his agent's container, a developer building a 3D-print settings advisor pipes Docker's full process list through text searches and guesses. The Docker Compose development stack of self-hosted Claude Managed Agents makes the guessing unnecessary, because the sandbox containers in which agent tools run carry the Docker label `cma-server.sandbox`.

He leaves the chat with the agent open and, in the terminal that he keeps for `docker compose`, filters on that label:

```bash
docker ps --filter label=cma-server.sandbox
```

The output shows the same container that the agent named when he asked it to run `hostname` with the bash tool, a name beginning with `cma-sandbox-`. An empty result can come down to timing, since a sandbox container exits about a minute after a turn ends. In that case he asks the agent to run `hostname` once more and repeats the `docker ps` command while the agent is replying.